**`List<ToolUnion>` and the wait tool in the Claude C# SDK**

`List<ToolUnion>` holds a request's tools in C#, and for async tools on the Messages API it must include the wait tool, a `WaitTool20261101` instance. Properties are set with object initializers throughout. `MaxWaitSeconds` gives the longest single wait, `MaxRetries` on `AnthropicClient` raises the retry count, and `Status = ToolResultBlockParamStatus.Running` on a `ToolResultBlockParam` tells Claude that the call's outcome will come later.

```csharp
AnthropicClient client = new() { MaxRetries = 10 };

// add to the List<ToolUnion>
new WaitTool20261101 { MaxWaitSeconds = 600 }
```